`left_click`, `right_click`, `middle_click`, `double_click` and `triple_click` are click actions in the Claude Messages API computer toolset. The first three click the left, right or middle mouse button respectively. `double_click` double-clicks the left mouse button, and `triple_click` triple-clicks it. Each of the five acts at the specified (x, y) pixel coordinate, or at the current cursor position if `coordinate` is omitted.